**Q: What happens if I run a Claude for Manufacturing CAD skill and forgot to open the Fusion file?**

The plugin's CAD adapter reference, `cad-adapter.md`, instructs Claude to "say so and stop." A missing document is treated as a precondition that isn't met yet. It is explicitly not a degradation to work around.

This follows from how the Fusion backend operates. It acts on whatever design is currently open in the Fusion desktop app, does not work with the web client, and has no server-side path for fetching a document. With nothing reachable except the open design, the adapter's instruction is to report that the needed document is not open and go no further. The fix on the user's side is to open the document in the desktop app.